The morning after an app update, Leila, a front-end developer, found that her team's staging site no longer loaded inside Claude Desktop. The site requires a certificate from each visiting machine. Claude's replies and her connectors still worked.

A breaking change in Claude Desktop v5.11492.0 (2026-11-12) explains the symptom. The built-in browser and the preview panes began sending a client certificate only to sites listed in `builtinBrowserClientCertificateHosts`. In a third-party (3P) deployment like hers, which uses the organization's own model provider, with `builtinBrowserEnabled` on, a site that requires a client certificate stops loading in those panes until it is listed. Gateway and connector connections were not affected.

Leila asks her administrator to list the staging site, since only machine-wide device management can set that key.